A night-shift supervisor wonders whether an ordinary morning report could quietly reassign which machine on the shop map matches which machine in the data. Under the floor layout contract in Anthropic's claude-for-manufacturing plugin, it cannot.

The floor layout is the stored record of what was read from a plant's floor plan. Only the setup turn of the `daily-production-report` skill writes it, at step 9a, and that turn must be attended. The write comes only after two things have happened: the person has confirmed the matches between labels on the drawing and assets in the data, and the person has typed a name or role. That typed value goes into the `Confirmed by` line, and without it nothing is saved. Every other run only reads the layout.